**Q: I'm tidying up old keys and want to know who made each one. Some show null for the creator, though. Why?**

The Claude API's `APIKey` object records this in `created_by`, which holds the `id` and `type` of the actor that created the key. The `type` is either `"user"` or `"service_account"`:

```json
"created_by": {
  "id": "user_01WxYzAbCdEfGhJkMnPqRsTu",
  "type": "user"
}
```

A `null` value means the creator is not recorded. That happens with legacy keys, workload-identity-federated keys and system-created keys, so for those `created_by` can't tell you who made them.